An audit needs something with flaws to examine, so the Tamberwick Home support-desk example in Anthropic's single-agent-loop-kit ships its original design with the gaps still in place. That design puts one router in front of six subagents, every one of them carrying a separate prompt, set of tools and context. Because the gaps are deliberate, the code should not be reused as a base for a new project, a warning the example's README states outright. This "before" system is found in `app/`.